Screen reader mode in Claude Code, the plain linear-text interface, is turned off by reversing whichever method enabled it. That means starting without the `--ax-screen-reader` flag, unsetting the `CLAUDE_AX_SCREEN_READER` environment variable, or setting `axScreenReader` to `false` in the user settings file. Giving `CLAUDE_AX_SCREEN_READER` the value `0` keeps the mode off even when the `axScreenReader` setting is `true`.